A bug report on a daily stock-room briefing tool says the spending setting "does nothing." The developer raised it step by step, and the briefing on screen stayed the same length each time. The prompt tells Claude to keep it under 150 words.

The setting is effort, the Claude API option in `output_config` that determines how many tokens Claude spends on a response. When a prompt fixes the reply length, a higher level can change the amount of thinking while the visible text holds steady. Anthropic's sweep on Claude Opus 5.5 showed this: the prompt asked for a recommendation in under 200 words, and the visible reply was about 400–480 tokens at `low`, `medium`, `high`, `xhigh` and `max` alike. Thinking carried the difference.

To see the effect with the Python SDK, the developer should log `response.usage.output_tokens_details.thinking_tokens` at each level, counting 0 when `output_tokens_details` is empty.